**Q: I handle people operations and care mostly about automation and reporting. What does the Deel plugin give Claude for workflows and analytics?**

The Deel plugin for Claude includes two tools in each area. For workflows, it has `add_workflow_trigger` and `add_workflow_actions`, named for adding a trigger and adding actions to a workflow. For analytics, it has `create_analytics_tile`, named for creating an analytics tile, and `get_analytics_metadata_by_entity_name`, named for fetching analytics metadata by an entity's name. Deel's listing in the Claude marketplace says the plugin brings your people data and workflows directly into Claude once Claude is connected to your Deel account.